**Where remote session metadata lives in the Compliance API**

Anthropic's Compliance API keeps the description of a remote session (a Cowork session in an Anthropic-managed cloud environment) apart from what was said in it. Transcript content comes from the messages endpoint, `GET /v1/compliance/apps/sessions/remote/{claude_remote_session_id}/messages`. Session attributes come in a metadata object that covers one session and contains no transcript. A caller meets that object in the list response from `GET /v1/compliance/apps/sessions/remote` and again in the `session` field of the messages response. Its name is `RemoteListResponse`.